Users of a newsletter builder want a "revert" button after Claude rewrites their email templates. The developer remembers a built-in rollback command from 2024 and plans to rely on it with a Claude 4 model.

That command was `undo_edit`, part of Claude Platform's text editor tool for viewing and modifying files. On April 29, 2025, Anthropic released `text_editor_20250429`, the version for Claude 4, which removed `undo_edit` and kept every other capability. The release also updated the tool name to reflect its `str_replace`-based architecture. The later `text_editor_20250728`, provided as `str_replace_based_edit_tool`, did not restore the command.

The application can instead copy each file before an edit and restore from the copy. In Python, with `backup_dir` kept outside the directories Claude can edit:

```python
import os
import shutil
import uuid

def backup_file(file_path, backup_dir):
    backup_name = f"{uuid.uuid4()}-{os.path.basename(file_path)}"
    if os.path.exists(file_path):
        return shutil.copy(file_path, os.path.join(backup_dir, backup_name))
    return None
```